**Should I pull the summary out of the response and re-inject it as a user message? That's how our homemade summarizer worked.**

There's no need with threshold compaction on the Claude Messages API (beta header `compact-2026-01-12`, edit type `compact_20260112`). The summary arrives in a `compaction` block inside the response content, and the way to continue is to append that content whole, as an assistant turn. In the Python SDK:

```python
messages.append({"role": "assistant", "content": response.content})
```

Do this after each request with compaction enabled, so any `compaction` block is included when one is present. On the following request, the API drops every content block before the `compaction` block and continues the conversation from the summary.